**Q: Is `AskUserQuestion` limited to one question per call? I have a cost limit and a pick-the-winner decision to put to the user.**

A single call can carry both. The `AskUserQuestion` tool accepts several decisions at once, each posed as a question with concrete options, so the cost limit and the choice of which result to apply can travel together.

The claude-api skill's `latency-optimize` workflow gives each question two to four options, with the recommendation first and labelled "(Recommended)"; its opening questions about restrictions use "(Default)" instead. Leave out a hand-written "Other" choice, since the tool appends a free-text option automatically. The findings go in the reply first, and the call follows. The tool can be missing, as in headless runs, where the fallback is one short question at a time.